**Asserting how often Claude called a tool, including never, in a Claude Code plugin eval**

When a Claude Code plugin eval case needs to prove that Claude stayed away from a tool, the check sets a lower bound and an upper bound of zero together: `min: 0` and `max: 0`. Both are needed, because the lower bound otherwise stays at 1, while the upper bound has no limit unless set. An optional `input_match` regex narrows the count to calls whose input, encoded as JSON, matches it. Under `claude plugin eval`, available from Claude Code v2.1.269, this call-counting grader is `type: tool_used`, with the tool named in `tool`.

```markdown
---
type: tool_used
tool: Agent
min: 0
max: 0
---
```